To find the commissions for one sales rep, for one order or for a range of dates, a B2B brand that uses the Velocity app on its Shopify store can turn to a Claude plugin. Rep, order and date range are the three lookups that the Claude marketplace listing names for commissions, and the plugin that offers them is Velocity for Shopify.